**Which Anthropic skill handles requests for Slack GIFs?**

A request such as "make me a GIF of X doing Y for Slack" calls for knowing the constraints on Slack GIFs, having tools to validate the result, and understanding animation concepts. Anthropic bundles those three things into one skill, a folder of instructions and resources for Claude, published in its GitHub repository anthropics/skills. That skill is named slack-gif-creator, its file is `skills/slack-gif-creator/SKILL.md`, and animated GIF requests for Slack are the stated trigger for using it.